To show leadership how a KPI compares with its target, a report can place target and actual side by side, mark the trend as up, down or flat, and add a green, yellow or red status. Ongoing work can be shown by listing every item with its owner, status, ETA and notes. These are the Key Metrics table (`| Metric | Target | Actual | Trend | Status |`) and the In Progress table (`| Item | Owner | Status | ETA | Notes |`) in the template of status-report, a skill in Anthropic's Operations plugin.